Element-by-element mapping, a pin cite in every cell and gap detection are what counsel get when charting a claim in Anthropic's `litigation-legal` plugin (claude-for-legal repository). On the patent side, the chart can address infringement, invalidity or review. On the civil side, it can cover any cause of action or defense. A template library of causes of action comes bundled with the skill that builds both types, which is `claim-chart`.